Reviewing scientific literature, discovering drugs and targets, analyzing the clinical trial landscape, and exploring genes, targets and biomarkers are four research tasks that one life sciences connector for Claude says it can power. These workflows appear in the Claude marketplace listing of the Amass Connector, which unifies publications, trials, drugs, genes, regulatory approvals and patents in one cross-linked connector.